**Q: Hi! I've got a folder literally named `photos [2024`, and my Claude Code rule never loads for it. The other patterns in the same rule are fine. What's going on?**

The `[` is the culprit. In the glob patterns of a rule's `paths` field, `[` begins a bracket expression such as `[abc]`. Your pattern `photos [2024/**` can't be read as one, so it is invalid and matches nothing. An invalid pattern doesn't affect its neighbors, which explains why the rule's other patterns keep working.

To match a literal `[` in a name, escape it with a backslash and wrap the pattern in single quotes:

```markdown
---
paths:
  - 'photos \[2024/**'
---
```